**We wrote our own `IAnthropicBedrockCredentials` in C#. Since updating Anthropic.Bedrock, requests containing non-ASCII text get a wrong signature. I assumed 1.1.2 was only a performance fix?**

It was a performance fix, but it changed the bytes that your class signs. Version 1.1.2 (2026-12-09) of the Anthropic C# SDK's Anthropic.Bedrock package reduced memory allocation for large image and PDF requests. With that release, request bodies stopped escaping `+`, `<`, `>`, `&`, `'`, backticks and most non-ASCII text as `\uXXXX`. The JSON has the same meaning, yet a custom `IAnthropicBedrockCredentials` now receives non-ASCII UTF-8 bytes. An implementation that hashes the body as ASCII text produces a wrong signature for requests with such characters, so check whether yours treats the body as ASCII before hashing it.